On Monday morning, Mei reopens a Claude Code session in VS Code that she had used all through the previous week to rework a mobile app's checkout screen. The session was compacted along the way, and the early discussion that she wants to reread is no longer on screen. Claude Code for VS Code has a control for this, called Show older messages, which brings back earlier messages. It applies in two situations: when a user reopens a compacted session, as Mei has done, and when a user works in a very long one. She uses Show older messages and the earlier part of the conversation returns. The feature shipped the week of December 14–18, 2026.